In an Anthropic federation rule, `token_lifetime_seconds` applies to the output of the token exchange. With `"token_lifetime_seconds": 600`, the Anthropic access token that an Azure workload receives for Claude API calls lasts 600 seconds. The Microsoft Entra token that the workload presented is a different token, and this field does not set its lifetime. Your code does not need to watch for expiry of the access token, because the Anthropic SDK refreshes it for you.